AI tools have spread through a manufacturer's departments, and the IT director has questions: what can the agents see, could they or the staff be tricked by fake messages, which AI clients are in use, and how can teams ship AI software safely?

Four partner listings on Claude Marketplace's "Agents and products" page match these questions, each in the vendor's own description. Cyera's listing says it secures agents "from the data layer up." Doppel's listing describes an agentic social engineering defense platform that stops phishing against people and AI agents before it becomes a breach. Runlayer's listing reads, "Discover, secure, and manage AI clients across your enterprise." Tines 3B's listing says it builds, deploys, and operationalizes AI software securely, with enterprise-wide visibility and control. She can ask her Anthropic account team whether the company is eligible to buy through Claude Marketplace, which is in limited preview.